**I'm scripting a smoke test for our self-hosted runner. If I run `claude -p` with `--environment`, will it sit there until Claude answers?**

It won't. With `--environment`, the Claude Code CLI creates a cloud session on the self-hosted environment you name, prints the session ID and a link to the session, and exits without waiting for Claude's reply:

```bash
claude -p "<prompt>" --environment <environment-id> --output-format json
```

With JSON output, a successful dispatch is one line that includes `session_id` and `url`. Your script has to collect the reply another way, for example through a Stop hook on the runner that saves each turn's final message. The flag requires Claude Code v2.1.224 or later on the machine running the command. Self-hosted environments, where cloud sessions run on a runner image you maintain, are in public beta on Team and Enterprise plans.